**Streaming and `schema_enforcement_failed`: open blocks**

`schema_enforcement_failed` has two visible effects on a streamed Claude API response from a model later than Claude 5.5. First, the block of a strict tool call (`strict: true`) that doesn't match its schema can stay open. Second, in the Python and TypeScript SDKs, the final message built by a stream helper can end with a `tool_use` block whose `input` is incomplete. Tool calls from such a response shouldn't be run.